# Troubleshooting: 404 `not_found_error` from a retired Claude model

**Symptom.** A request to the Messages API on the Claude API used to succeed and now returns a 404 `not_found_error`.

**Likely cause.** The request names a retired model. Anthropic first deprecates a model, which leaves it functional and assigns a retirement date. Once the model is retired, requests to it fail. Compare the model ID in your request with the cases below.

**The ID is `claude-sonnet-4-5-20250929`.** Claude Sonnet 4.5 left Anthropic-operated platforms, including the Claude API, on November 30, 2026, following a deprecation notice on September 30, 2026. Change the ID to `claude-sonnet-5-6` and work through the Claude Sonnet 5.6 migration guide.

**The ID is `claude-sonnet-4-5`, with no date.** This is the same model, and the retirement included it. Removing the date suffix from `claude-sonnet-4-5-20250929` does not restore service. Expect the same result for Claude Opus 4.5: `claude-opus-4-5` retires together with `claude-opus-4-5-20251101`.

**The ID is `claude-3-7-sonnet-20250219`.** Claude Sonnet 3.7 was retired on February 19, 2026, after being deprecated on October 28, 2025. Its recommended replacement is `claude-sonnet-5-5`. Note that this target differs from the one for Claude Sonnet 4.5, which is `claude-sonnet-5-6`.

**The ID is `claude-3-5-haiku-20241022`.** Claude Haiku 3.5 shares the February 19, 2026 retirement date with Claude Sonnet 3.7, although its deprecation came later, on December 19, 2025. Use `claude-haiku-4-5-20251001` in its place.

**Finding other affected callers.** On the Usage page in Claude Console, click **Export** and review the CSV, which breaks usage down by API key and model.